**The run_eval function**

`run_eval` is the main orchestrator of the Python evaluation pipeline in the Claude Academy course "Claude with Amazon Bedrock". It accepts the dataset of test cases and loops through all of them. For each one it calls `run_test_case`, the function that gets Claude's output for a case and grades it, and appends the returned result. When the loop finishes, it returns all results as a single list.

```python
def run_eval(dataset):
    results = []
    for test_case in dataset:
        result = run_test_case(test_case)
        results.append(result)
    return results
```